An IT director at a regional logistics firm wants help putting Claude into daily use. He has seen the large consultancies at the top of a partner list and wonders which firms appear in the group below them.

On the Claude Service partners page (claude.com/marketplace/service-partners), the group after Global Premier is headed "Preferred partners". It is one of three tiers in the directory, the third being Select. The firms shown under that heading include Aivar Innovations Private Limited, Bounteous, Caylent, CI&T, Classmethod and Entelect.

Their descriptions differ, which gives him a way to narrow the field. Caylent points to its AWS and Anthropic expertise, Classmethod is a Japanese cloud integrator that is also labelled Reseller, and Entelect addresses CIOs and technology leaders who need accelerated software delivery. He can open each firm's link from the page to read further.